SEP-1319, the Model Context Protocol (MCP) proposal created on 2025-08-08 and now Final, listed reduced clarity among its motivations. At the time, the specification tied each request's data payload to the JSON-RPC method that transported it. Developers had to mentally parse the JSON-RPC transport structure just to understand the core data being exchanged. The added cognitive load made the specification difficult to read and difficult to implement correctly.